Halfway through designing a code-review assistant for an open-source project, a maintainer sketches a recovery routine: whenever the login to the GitHub tool server fails, throw the session away and start a fresh one, since the first failure is presumably final.

In Claude Managed Agents it isn't final. When a vault credential (a secret that Anthropic stores and injects for you) is invalid for a declared MCP (Model Context Protocol) server, the session is still created and a `session.error` event describes the auth failure. Authentication is then retried the next time the session moves from `session.status_idle` to `session.status_running`. The retry is tied to that status transition, so the maintainer should expect the next attempt when the idle session starts running again. Discarding the session is not needed merely to get another authentication attempt.